# How to poll for new compliance review notices

This procedure keeps a local copy of Anthropic's review notices up to date through the Claude API's beta Compliance API. It uses List Review Notices, `GET /v1/compliance/review/notices`, which an Admin API key with the `read:compliance_review_cases` scope can call.

1. **Keep a marker.** Store the largest `created_at` among the notices that you have read. That field records when Anthropic sent a notice.
2. **Send the marker as `created_at[gte]`.** This is the at-or-after filter. Leave `page` out of the first request.
3. **Choose page size and order.** `limit` accepts 1 to 100 and defaults to 20. `order` sorts by `created_at` and then by `id`; it is `desc` (newest first) by default, and `asc` gives oldest first.
4. **Read every page.** A response holds a `data` array and a `next_page` cursor. Send the cursor back as `page` until `next_page` is null. Keep the filters and sort order unchanged, because a cursor works only with those of the request that returned it.
5. **Match by `id`.** The `created_at[gte]` filter also returns notices slightly older than the time you sent, so that a poll misses nothing. Expect to see notices that you already have, and recognize them by their `rvn_...` ID.
6. **Move the marker after the last page.** Store the new largest `created_at` only once all pages are read.

A first-page request, with the marker in `$MARKER`, looks like this:

```bash
curl -G https://api.anthropic.com/v1/compliance/review/notices \
    --data-urlencode "created_at[gte]=$MARKER" \
    --data-urlencode "limit=100" \
    -H 'anthropic-version: 2026-10-21' \
    -H "Authorization: Bearer $ANTHROPIC_API_KEY"
```

Later pages repeat the same command with `--data-urlencode "page=$NEXT_PAGE"` added, where `$NEXT_PAGE` is the previous response's `next_page`.